**A hallway conversation about a score that went up**

Priya and Marcus maintain a Claude-powered app that drafts replies to customer emails. Marcus has been improving it with the `/claude-api hillclimb` workflow, which repeatedly changes an app and re-scores it on a fixed eval.

**Marcus:** The cases I've been studying nearly all pass now. I'm ready to announce it.

**Priya:** Those are the cases you read while iterating. Progress on them is part of the process. What you announce is how far the test-set score moved from where you started.

**Marcus:** Then I could read the test cases too and fix whatever fails there.

**Priya:** You'd be tuning on the very cases that score you. The number would rise and you'd have fooled yourself, because it would stop being an independent check.

**Marcus:** Fair. For the next round, the summary shows refund emails scoring lowest, so I was going to add refund instructions.

**Priya:** Have you opened those transcripts? A low average tells you where failures cluster and leaves out why. Read what the app was given and what it wrote. Guessing a cause from summary statistics is the shortcut this workflow asks you to resist.

**Marcus:** And if quality is as high as it's going to get?

**Priya:** Raising quality is the usual goal, though the same loop is used just as often to push cost or latency down. The condition is that quality holds while you do it. A faster reply that scores worse doesn't meet that goal.

Marcus went back to the refund transcripts before choosing a change, and left the test cases alone.